**Before and during the pilot: health data work at the International Rescue Committee in Burkina Faso**

The International Rescue Committee (IRC) piloted a Claude-built HTML dashboard for frontline health data in Burkina Faso. The contrasts below are those drawn by Kristy Crabtree, the IRC's global lead of technology for programs, in an interview with Anthropic.

| Aspect | Usual situation | In the pilot |
|---|---|---|
| Visualizations per site | Staff lack time to build unique ones for each site on a recurring basis. | A facility manager drags and drops the local Excel file into a light HTML file. |
| Building an HTML dashboard | Engineers would be required, at a cost that would have kept the IRC from pursuing it. | Crabtree and the Regional Measurement Advisor made the template with Claude. |
| Connectivity | Many settings lack it, so a dashboard that requires the internet isn't possible. | No connectivity is needed. |
| Coaching | Tech projects normally require a lot more of it. | Teams took the template and modified it themselves. |
| Engagement by non-measurement staff | Health professionals faced a pivot table. | The quality of the visualizations made the information easier to engage with. |

The Excel files come from a manual process. Because of electricity, connectivity and resourcing problems, especially in sub-Saharan Africa, facility data often starts in a register, a paper notebook of aggregate numbers. IRC staff go into the facility and transfer it to Excel.

Crabtree noted two further effects. The teams started tracking targets versus actuals and associated grants, which she would not normally have tracked on her own. Visualizations they could adjust and adapt over time also gave them better discussions about the data than they had ever had before.